**As an enterprise admin, what visibility do I get into Claude for M365 once it's deployed?**

Claude for M365, the set of Claude-powered add-ins for Excel, PowerPoint, Word, and Outlook, gives enterprise admins three observability tools. The first is OpenTelemetry audit, which provides the audit trail for the add-ins. The second is usage analytics, and the third is spend tracking. Use the OpenTelemetry audit for auditability, the analytics to understand how the add-ins are used, and spend tracking to follow costs. Security architecture diagrams are available to admins too.